**User and assistant messages on Amazon Bedrock**

User messages and assistant messages are the two main message types you work with when using Claude on Amazon Bedrock. A user message has the role `"user"` and holds content you want to feed into the model. An assistant message has the role `"assistant"` and holds content the model has produced. In a chat window, "Define quantum computing" would be the user message and the AI's reply would be the assistant message.